**If MCP releases are six months apart, I assume each one is worked on for six months?**

No, the cycle is longer than the gap between releases. Under SEP-3398, the Model Context Protocol process proposal accepted on 2026-10-14, every specification release has an eight-month cycle that starts eight calendar months before its target release date. The cycle has three phases. The first two months go to planning. A defined review window follows, in which the Core Maintainers review proposals. Stabilization comes last and runs up to publication. Eight-month cycles fit a six-month cadence because the final two months of one cycle overlap the planning of the next.